**Pointing Claude Science at data on a server**

To analyze data stored on a server, lab machine, or cluster, write the folder's path into the request, as in "Plot the counts in /data/liver-rnaseq." The default behavior leaves that data untouched: Claude reads it without making changes and writes results to the folder picked during setup. This is how Claude Science handles data on a machine connected with remote control.